Partner-operated platforms are excluded from Anthropic's HIPAA readiness, the arrangement for processing protected health information (PHI) with Claude under Anthropic's Business Associate Agreement (BAA). Two platforms are in this category: Claude Models on Google Cloud (Google managed) and Amazon Bedrock. On both, the cloud provider is the data processor, and that platform's compliance documentation is the place to look. They are distinct from Claude Platform on AWS and Claude Models on Google Cloud (Anthropic managed), where HIPAA readiness applies to the eligible features each supports.